**Unresolved external `$ref` under SEP-2106**

An unresolved external `$ref` is a JSON Schema reference to something outside the document that the implementation has not loaded. SEP-2106, the Final Model Context Protocol (MCP) proposal created 2026-01-06, says that tool schemas failing to validate for this reason SHOULD be rejected rather than silently treated as permissive. The case can arise in ordinary processing, because the same proposal forbids implementations from automatically dereferencing a `$ref` that resolves to a network URI and requires any fetching mode to be disabled by default.